**Choosing App Attest among Claude Platform's authentication options**

Claude Platform lets a caller authenticate in several ways, including CLI sign-in, Workload Identity Federation, App Attest and API keys. One of them, App Attest, is built for a specific situation: an iOS or macOS app that calls the Claude API directly from the user's device. It relies on Apple's App Attest service, through which each installation proves that it is a genuine, unmodified build of the app registered in the Claude Console.

Three questions show whether App Attest fits.

*Where do the requests go?* App Attest works only when the app sends its requests to the Claude API at `api.anthropic.com`.

*What does the app need to do?* Anthropic issues each attested device an access token that lasts 1 hour and permits two operations: sending messages and counting tokens. Usage is billed to the workspace chosen when the app was registered. The app ships no API key, and the developer operates no proxy.

*Can the project accept beta software?* The place to configure App Attest is the Claude for Foundation Models Swift package, Anthropic's library for Apple Foundation Models. That package is in beta. It requires the OS 27 betas, and its APIs might change while the beta lasts.

An app team that picks App Attest will probably still use a second option from the list. Attestation needs a physical device, so neither the Simulator nor hardware lacking a Secure Enclave can perform it. During development in the Simulator, the app authenticates with an API key instead.